"We are not rewriting it," says the engineering manager of a vacation rental site about the booking assistant that guests use daily. She does want to know how it measures up against a well-designed reference, and she would adopt a few pieces if they are clearly better.

The `/review-commerce-agent` command allows selective adoption. It is one of four commands in the Claude Code plugin shipped with Claude for commerce, Anthropic's open-source blueprint for shopping and merchant agents, and it is meant for an agent you already run:

```
/review-commerce-agent
```

It maps the existing agent, compares it with the reference, and converts the parts that the team picks. The choice of what changes stays with her engineers, who can read the comparison and select two pieces or ten. The reference that the plugin reads is the cloned blueprint repository from https://github.com/anthropics/commerce-agents.